**Dismissing helpers that are waiting for more work**

Once Obinna's code-review workers deliver their findings, they sit waiting for follow-up requests. His workaround is restarting the whole process to clear them, but he would rather let the coordinating agent decide when they are no longer needed.

The async subagents pattern in the Claude Cookbook recipe "Async multi-agent orchestration" (June 2026, Anthropic Python SDK plus `asyncio`) gives the lead, its coordinating agent, a `kill_subagents` tool. The tool takes `subagent_ids`, an array with at least one helper name. In the sample run with Claude Opus 4.8 (`claude-opus-4-8`), the lead dismissed three helpers that were waiting for further instructions in a single call:

```
[lead] kill_subagents({'subagent_ids': ['helper1', 'helper2', 'helper3']}) → cancelled: helper1, helper2, helper3
```

The handler cancels each named task that is still running and marks its status `done`. When none of the names match a running helper, it returns `no matching active helpers`.